Additional performance strategies for Claude ticket routing are meant for complex scenarios and go beyond standard prompt engineering techniques and guardrail implementation strategies. A taxonomic hierarchy of classifiers addresses cases with 20+ intent categories. Vector databases with similarity search retrieval address highly variable tickets. Explicit edge-case handling addresses scenarios in which Claude might misclassify a ticket. All three are options that might be helpful to consider, not required steps.